A cache hit in Claude prompt caching, meaning a request that reads a stored prefix, restarts that entry's timer. The refresh adds nothing to the bill beyond the read itself, whose price differs by model, and it applies equally to the 5-minute and the 1-hour TTL (time-to-live). One consequence is that a 5-minute entry has no fixed end date under steady use: as long as requests sharing the prefix start less than 5 minutes apart, the entry stays warm indefinitely.